`medium` effort is the recommended starting point for both Claude Opus 5.6 and Claude Sonnet 5.6. It is their default for the effort parameter, which controls token spending, but the advice is to set it explicitly and then test other levels on your own tasks. For Claude Opus 5.6, use `low` where quality holds and a higher level where the quality gain is worth the cost. In Python:

```python
response = client.messages.create(
    model="claude-sonnet-5-6",
    max_tokens=4096,
    messages=[{"role": "user", "content": "Review this migration plan"}],
    output_config={"effort": "medium"},
)
```